A comma in a Claude Code hook's `matcher`, the string that names the tools the hook applies to, behaves differently by version. Claude Code v2.1.191 or later treats `,` as a list separator equivalent to `|`, so `"Edit,Write"` matches the same tools as `"Edit|Write"`. Versions before v2.1.191 evaluate the comma as a literal character, which means `"Edit,Write"` matches nothing and the hook never fires. On those versions, switch to `|` or upgrade Claude Code.